Body text is not the only thing Claude sees in an open Word file: bookmarks, tables, footnotes, tracked changes, and comments are read too. Access is limited to the one document that is open in Word at the time. Anyone working with regulated or highly sensitive data is advised to apply the data handling policies of their organization. This is the reading scope of the Claude for Word add-in.